**Q: I installed our research preview MCP tunnel with Helm and a Tunnels API key months ago. Does that key matter now that we're migrating?**

Yes. Helm records the Tunnels API key in its release history Secrets, so the key stays recoverable from your cluster until it's revoked.

Ask an Owner or Primary Owner of your Claude Enterprise organization to revoke it before the migration starts. In claude.ai, they open **Organization settings > Tunnels** and click **Manage keys** under **Tunnels API**. The rule applies to any research preview tunnel that was installed with this key, and it repeats: after each later use of such a key, have it revoked too.